A single `range` loop does not reach individual events from the beta streaming tool runner in the Claude API Go SDK. The first loop hands over a group of events together with an error, and a nested loop unpacks that group into single events, again paired with an error. Both errors need checking. The method at the top of this two-level iteration is `runner.AllStreaming(ctx)`.

```go
for events, err := range runner.AllStreaming(ctx) { // outer level
    if err != nil {
        log.Fatal(err)
    }
    for event, err := range events { // inner level
        if err != nil {
            log.Fatal(err)
        }
        fmt.Print(event.Delta.Text)
    }
}
```